A refactoring job has kept Yuki in the same Claude Code session for weeks. Claude has read a great many files, the conversation has been compacted, and picking it back up felt slow enough that she was tempted to start fresh and lose the history.

Two resume improvements in Claude Code 2.1.281, dated September 23, 2026, apply to her. The first shortened the time to resume long sessions that had read many files, and the file cache restored on resume matched the files as they were when Claude read them. The second sped up resuming very long sessions that had been compacted, a gain most noticeable through the Agent SDK and Claude Desktop. Yuki can keep her existing session and resume it; `claude --version` shows whether she has 2.1.281 or a later release.